# How a session ends on a Claude Code self-hosted runner

In a self-hosted environment (public beta on Team and Enterprise plans), the runner process hosts Claude Code cloud sessions in slots. Four flags shape what happens when a session leaves its slot.

Idle release comes from `--release-idle-session-min <n>` (`SELF_HOSTED_RUNNER_SESSION_IDLE_MS`). After a turn finishes, or while the session waits for the user's action, N minutes of inactivity free the slot. The default, `0`, disables this. Some sessions never count as idle, so the flag should be paired with `--kill-session-after-min`, the wall-clock limit. A finished background task keeps the session busy for no longer than the `SELF_HOSTED_RUNNER_BG_RESULT_GRACE_MS` window, and `--hold-idle-file` delays a release.

Commits can be saved with `--push-outcome-on-release` (`SELF_HOSTED_RUNNER_PUSH_OUTCOME_ON_RELEASE`, off by default). When the runner initiates the end, as in a drain or an idle release, it pushes primary session branches that have new commits to `origin` before deleting the workspace. The push is best-effort and adds 30 seconds to the shutdown budget, and resuming from those branches takes git 2.29 or later. Restrict push access to `claude/*` refs. Repositories prepared by a `checkout` hook aren't pushed; snapshot them from the `post-session` hook.

The Claude process gets `--session-stop-grace-sec <n>` (`SELF_HOSTED_RUNNER_SESSION_STOP_GRACE_MS`) to exit cleanly before it is force-killed. That is 5 seconds by default, worth raising when the child's own `SessionEnd` hooks need longer.

Cleanup belongs to `--remove-session-state [bool]` (`SELF_HOSTED_RUNNER_REMOVE_SESSION_STATE`, off by default, v2.1.268 or later). It deletes the session's directories under `<base-dir>/_sessions/` whatever the outcome, so a failed or interrupted session leaves no debug log on disk. The directories survive if the runner is killed or reaches its drain deadline before cleanup runs.